Developers who want worked examples of building with the Claude API can find them gathered in one GitHub repository. The examples take the form of Jupyter notebooks along with Python code. That collection is called Claude Cookbooks, and it lives on GitHub under the anthropics organization at the repository path anthropics/claude-cookbooks.